**Q: My understanding is that once Claude for Financial Advisors clears a client letter, it's compliance-approved and I can send it. Have I got that right?**

No. Anthropic describes the compliance workflow in the Claude for Financial Advisors plugin as a pre-check ahead of your firm's review, and says it is not an approval. The workflow checks client-facing drafts against the SEC Marketing Rule, flags what may need a closer look and what your CCO (chief compliance officer) should see, and suggests rewording and disclosures. It gives you two things: a working file for your CCO and a clean redraft of the text. Your firm's own review still follows.